**Q: Which Claude Platform features keep data that Enterprise Frontier Safeguards doesn't reach?**

Any feature that stores data for its own use. Enterprise Frontier Safeguards (EFS, in beta) covers Messages API requests in a workspace configured for it, whatever the model, but it excludes that feature-held data. Examples include:

- code execution containers
- Files API uploads
- Batch API results
- Claude Managed Agents sessions

Using a feature from inside a Messages API request doesn't bring its data under EFS. If a request in an EFS workspace runs code execution, the container's data remains outside EFS. Check the data retention rules of each feature separately.